**The plugin-dev development workflow**

The development workflow of Anthropic's plugin-dev toolkit for Claude Code plugins has five stages. First, design the structure, meaning the manifest and layout, with the plugin-structure skill. Second, add components (commands, agents, skills, hooks), with guidance from all the skills. Third, integrate services, which are MCP (Model Context Protocol) servers, with the mcp-integration skill. Fourth, add automation through hooks and validation, using the hook-development skill and its utility scripts. Fifth, test and validate.